**I've just noticed that sessions in Claude Managed Agents have threads. What can I actually do with them from the SDK? Can I follow one live, or remove one?**

Session threads have three methods in the beta Python and TypeScript SDKs: `client.beta.sessions.threads.list`, `retrieve` and `archive`. Removal means archiving, since threads have no `delete`.

To read a thread's events, call `client.beta.sessions.threads.events.list`. To follow them as a stream, call `client.beta.sessions.threads.events.stream`.

In Go, the thread methods are `List`, `Get` and `Archive` on `client.Beta.Sessions.Threads`, and the event methods are `List` and `StreamEvents` on `client.Beta.Sessions.Threads.Events`. The `send` method for events belongs to the session level, at `client.beta.sessions.events.send`.